**New to Claude Code cloud sessions. Where do the commands actually run, and who looks after isolation?**

By default, a Claude Code cloud session runs its shell commands and file edits inside an isolated virtual machine (VM) that Anthropic manages.

The answer changes if your organization routes sessions to a self-hosted environment. Those sessions run on your organization's own infrastructure, and three things become the responsibility of that deployment: isolation, network egress (outbound traffic), and git credentials. The controls Anthropic describes for its hosted environments, such as limited network access and GitHub credentials kept out of the VM, apply to Anthropic-hosted environments. If you aren't sure which kind you are using, find out whether your organization routes sessions to a self-hosted environment.